**Q: I'm new to server-side fallback on the Claude API. What does the per-attempt usage look like when one model declines and another answers?**

Server-side fallback (beta) retries a refused request on another model and records each attempt in `usage.iterations`. Every entry carries `type`, `model`, `input_tokens`, `output_tokens`, `cache_read_input_tokens` and `cache_creation_input_tokens`. Below, `FALLBACK_MODEL_ID` is a placeholder for the answering model:

```json
{
  "usage": {
    "input_tokens": 412,
    "output_tokens": 264,
    "iterations": [
      {
        "type": "message",
        "model": "claude-fable-5",
        "input_tokens": 535,
        "output_tokens": 0,
        "cache_read_input_tokens": 0,
        "cache_creation_input_tokens": 0
      },
      {
        "type": "fallback_message",
        "model": "FALLBACK_MODEL_ID",
        "input_tokens": 412,
        "output_tokens": 264,
        "cache_read_input_tokens": 0,
        "cache_creation_input_tokens": 0
      }
    ]
  }
}
```

The `message` entry is the declined `claude-fable-5` attempt, with 535 input tokens and no output. The `fallback_message` entry is the answer, and its 412 and 264 tokens equal the top-level counts.